mcpkit is the project that SEP-2663 (created 2026-04-27) names as holding the reference implementation of the Tasks extension for the Model Context Protocol (MCP), the extension that lets a server answer `tools/call` with an asynchronous task handle. The repository is github.com/panyam/mcpkit. The implementation is in the file `core/task_v2.go`, and a usage example is in the directory `examples/tasks-v2`.